Filling in an internal wiki page titled "What our key doesn't touch," a developer at a climbing-gym chain has covered chats and files but not people, lookups or exceptions.

Three entries belong there for Claude Enterprise with customer-managed encryption keys (CMEK):

- **Account data.** Users' names, email addresses, profile pictures and device names are encrypted with Anthropic's key.
- **Preserved records.** Anthropic can preserve specific records in three narrow cases.
- **Some search terms.** Certain searches send the typed terms in the request URL, so the terms might be recorded in logs outside the chain's key.

Such searches include boxes that look up projects, artifacts or members by name, on the web and in the apps. Chat search in Claude for iOS earlier than 1.260916 and Claude for Android earlier than 1.261123 does it too, and updating those apps keeps chat search terms out of the URL.